**If we still have plenty of input capacity left this minute but our output allowance is used up, does a Claude API request still go out as Priority?**

No. Anthropic checks two things when it handles a request: whether your organization has sufficient Priority Tier capacity in input tokens per minute, and whether it has sufficient Priority Tier capacity in output tokens per minute. A request gets Priority Tier, the tier served ahead of all other requests, when there is enough of both. Otherwise it proceeds at standard tier, with best-effort availability. This applies only to organizations with an existing Priority Tier commitment, because service tiers are legacy and commitments are no longer sold.